Creating an organizational group in the Zoom Workforce Management API is done with a POST, and the operation is called `createOrganizationalGroup`:

```
POST /workforce-management/organizational-groups
```

Fetching several organizational groups at once goes to the same path with a different method, and that operation is `getMultipleOrganizationalGroups`:

```
GET /workforce-management/organizational-groups
```

The Zoom plugin in Anthropic's `knowledge-work-plugins` repository lists both under the Organizational Groups tag of its Workforce Management endpoint inventory.